# Configuration review: Brave web search without images in Claude Desktop on 3P

The change under review targets Claude Desktop on third-party (3P), version 20.10192.0 or later. It sets `mcpAppWidgetsEnabled` (**Interactive content**) to `true` for ready-made cards and includes this entry for the built-in search server:

```json
{
  "managedMcpServers": [
    {
      "name": "Web search",
      "server": "websearch",
      "provider": "brave",
      "headersHelper": "/opt/org/bin/brave-headers",
      "toolPolicy": { "web_search": "allow" }
    }
  ]
}
```

**Comment 1: this also enables image search.** Image search is off by default, but with `provider` set to `brave`, the `mcpAppWidgetsEnabled` key turns it on, and Claude can then show web images in its answers in the Claude tab. Note too that records of Claude's responses leave out ready-made cards.

**Comment 2: block it if it isn't wanted.** The description asks for text search only. One added policy value turns off image search and keeps web search:

```json
"toolPolicy": { "web_search": "allow", "image_search": "blocked" }
```

**Comment 3: what traffic to expect if images stay on.** Search terms go to `api.search.brave.com` with the Brave key. Small copies of the images then load from `imgs.search.brave.com` without the key. The inference provider gets the terms and the image titles in the conversation, but not the images.

**Comment 4: the logging expectation needs a fix.** The description says `builtin_websearch_call` events will show what users searched for. That event, emitted on the desktop application's own stream, holds the search provider, query length, result count, duration, and status, and never the query text. The app exports it only when `otlpDesktopLogLevel` is `info` or `debug`, and the default is `error`.